**Argo CD manages our self-hosted Claude Managed Agents deployment. Can I leave auto-sync running while I install the egress gateway by hand?**

Turn it off first. Installing `cma-egress`, the proxy between sandboxes and the internet, involves changing Helm values and, if the environment has run sessions, scaling `cma-dispatcher` to zero replicas. Automated sync can revert those changes and restart the things you stopped. The same goes for any similar tool that manages the deployment.

Two conditions must both hold before you switch sync back on: everything is running again, and the configuration that Argo CD syncs from matches what you deployed.